**Q: I'm new to this. My curl call worked on one Vermont Medicaid PDF, so I assume a script can grab the whole set the same way?**

Only part of it. The state Medicaid scrape checklist (`STATES.md`) in the anthropics/healthcare fraud-detection skill says Vermont's DVHA index lists roughly 25 supplement PDFs split across two hosts. Files on vtmedicaid.com return 200 to curl. Files on dvha.vermont.gov are different, because Incapsula answers with a 403 there and a browser is needed. The checklist records two gaps as well: Vermont has no standalone Physician manual or Lab manual, and its home and community-based services (HCBS) waivers fall under DAIL. The index URL listed for Vermont is https://dvha.vermont.gov/providers/manuals.